To calibrate itself to one student, Anthropic's law-student plugin needs to know which classes that person takes, which bar jurisdiction applies, and whether the preferred learning style is drill-me or explain-to-me. It also collects the student's own documents, namely syllabi, papers, MBE sets, old exams, graded essays and past outlines. Both jobs, the personal questions and the materials intake, fall to the skill named `cold-start-interview`, published in the claude-for-legal repository on GitHub.